Keep the object returned when you add a file to a running Claude Managed Agents (beta) session, since its `id` is what a later removal needs. In Python:

```python
resource = client.beta.sessions.resources.add(
    session.id,
    type="file",
    file_id=file.id,
)
client.beta.sessions.resources.delete(resource.id, session_id=session.id)
```

Listing the session's resources also yields that value. The delete call corresponds to `DELETE /v1/sessions/{session_id}/resources/{resource_id}`, and the identifier it takes, in the form `sesrsc_01ABC...`, is the session resource ID.